ALL Accor, a Claude marketplace plugin for searching and booking Accor hotels, also serves users who already know which hotel they want. Its listing puts it this way: "Looking for a specific hotel? Just name it." The user gives the name of the Accor hotel and can see which rooms are available for their dates.